**Asking Claude for the time with a tool available (Python, Vertex AI)**

To ask Claude for the exact time while offering it a function to call, a Python program puts the question in a user message and sends it along with the function's JSON schema. The question is a dictionary with `role` and `content` keys, appended to a list called `messages`. The schema is `get_current_datetime_schema`, wrapped in a list for the `tools` argument. Both reach Claude through `client.messages.create()`, as in this request from Claude Academy's course on Claude with Google Cloud's Vertex AI:

```python
messages = []
messages.append({"role": "user", "content": "What is the exact time, formatted as HH:MM:SS?"})

response = client.messages.create(model=model, max_tokens=1000, messages=messages, tools=[get_current_datetime_schema])
```